Microsoft Foundry (hosted on Anthropic) supports the Files API, the upload-once file store for Claude, through the Messages API on all models. A request refers to an uploaded file by its `file_id` in a `document`, `image` or `container_upload` block. Managed Agents is not listed as a supported API for the Files API on this platform. That differs from the Claude API, where the Files API is available with both the Messages API and Managed Agents.